**Eligible for health features, yet no health data on a phone with a work profile**

A US user with Android 14 or later and a Pro, Max, or Ultra plan meets the basic requirements for Claude's beta health features, but may still see nothing. One thing to consider is whether an Android work profile is in use. Work profiles are not supported by Health Connect, and Health Connect is the channel Claude for Android relies on to read health data.